**Since the Anthropic Java SDK pings the API to keep connections open, is a huge `maxTokens` on a normal request safe now?**

Still best avoided. The Anthropic Java SDK does ping the API periodically to keep the connection alive, but that only reduces the effect of networks that drop idle connections. On such a network, a long non-streaming call can fail or time out before any response from Anthropic reaches you. For longer-running requests, consider streaming, and don't set a large `maxTokens` value on a request that doesn't stream. Non-streaming calls also carry a 10-minute timeout by default.